The tres-report-analyzer skill in the TRES Finance plugin for Claude Code groups Asset Balances, Historical Balance Format, V2, Archives and Balance Trends as balance reports. Its analysis of them covers total portfolio value, top holdings by fiat value, any zero-balance or negative-balance entries, and unverified tokens or missing prices. For Balance Trends it adds one more item: the largest movers, meaning the biggest absolute change.